The CrowdStrike Falcon Fusion plugin for Claude enforces practices that prevent common failures in Falcon Fusion workflows, according to its Claude marketplace listing. Two of those practices concern versions and validation. Every action in a workflow gets a version constraint. The workflow YAML is also validated locally before it is imported, which the listing says catches errors that would otherwise surface only at deploy time.